# Worked example: repairing a 214-line MEMORY.md in Claude Code

A developer reads a Claude Code transcript and finds a message that begins:

```text
Error: this write left the memory index at MEMORY.md at 214 lines, over its 200-line read limit.
```

`MEMORY.md` is the index of Claude Code's auto memory.

**What happened to the write?** It succeeded. All 214 lines are in the file.

**What is lost?** Claude Code loads only the first 200 lines or the first 25KB of the index at session start, stopping at whichever limit arrives first. If the file is within 25KB, the line limit applies here, and the last 14 lines are dropped on each read. The rest of the error says so: entries at the end are already invisible to readers.

**How short should the file become?** The error tells Claude to rewrite it to under 140 lines, not merely to get below 200.

**How is it shortened?** The developer can let Claude do the rewrite, or request it:

```text
Rewrite MEMORY.md. Keep one line per entry, move detail into topic files,
and merge or drop stale entries.
```

An entry that had grown to several lines becomes a single line, with its detail moved to a topic file. Entries that have gone stale are merged or removed. The developer may also trim the index by hand.

**Would an older version have said anything?** Before v2.1.210, Claude Code gave no signal at write time. The oversized index was silently truncated on the next load.